**Teaching a mouse-only driver to use the keyboard**

Say your desktop driver so far implements screenshots and clicks, and you now want Claude to enter text. Once the class gains `type`, `key` or `hold_key`, constructing it without an approval function fails with a configuration error. This rule belongs to the beta computer toolset in Claude's Python and TypeScript SDKs. The error doesn't occur when `configs` has switched the keyboard tools off. If you want them on, pass the approval function through the option named `confirm`:

```typescript
// MyDesktop: your driver class; confirm: your approval function
const desktop = new MyDesktop(display, { confirm });
```